How a TypeScript or JavaScript application authenticates to Claude on Google Vertex AI depends on how much control it needs. With no special requirements, the default Google Cloud authentication flow applies on its own. Customizing the setup means passing a `GoogleAuth` object as `googleAuth`. For advanced cases such as impersonation, an already configured `AuthClient` goes in as `authClient`. These three methods are the ones that the `AnthropicVertex` client in `@anthropic-ai/vertex-sdk` supports.